A contracting officer prefers to buy software through an existing government purchasing agreement, and she wants to know whether Anthropic's AI appears on any of them. It does, by way of Carahsoft, the company through which Anthropic resells and distributes Claude to government entities.

Through Carahsoft, Claude is available on the GSA Multiple Award Schedule. It is also available on cooperative contracts such as NASPO ValuePoint and OMNIA Partners. Those two are given as examples, and Anthropic refers buyers to Carahsoft's current contracts for the listing, so that is where the officer would check for an agreement her office uses. The Carahsoft channel is closed to commercial entities, which are not able to procure through it. A government buyer can also purchase directly from Anthropic instead.